**`organization_ids[]`: the one filter that joins `order_by=updated_at`**

`organization_ids[]` limits the Claude Compliance API's remote session list (Claude Enterprise) to given organizations. Apart from the `updated_at.*` bounds, it is the sole filter accepted when results are sorted by latest activity with `order_by=updated_at`. Sending `user_ids[]`, `project_ids[]` or a `created_at` range with that ordering gets a 400. The reverse mismatch, an `updated_at.gte` or `updated_at.gt` bound under any other ordering, gets a 400 too. Activity-ordered requests are also subject to a rate limit of their own.